# Four misconceptions about spending tokens on Claude Sonnet 5 agents

**"A short opening message is the cheapest way to start a coding agent."** In coding products on Claude Sonnet 5, ambiguous or underspecified prompts that are filled in gradually over multiple user turns tend to lower token efficiency, and sometimes performance. Stating the task, the intent behind it and the relevant constraints in the first human turn, clearly and accurately, can help maximize autonomy and intelligence while minimizing the extra token usage that follows user turns.

**"Computer use needs the largest image the model accepts."** With computer use, the application sends the model images of a screen. Claude Sonnet 5 handles a range of resolutions, and 2576px / 3.75MP is the upper limit. Anthropic's internal computer use testing points to a smaller size, 1080p, as a good balance of performance and cost.

**"Anything under 1080p is unusable."** Both 720p and 1366×768 cost less and still give strong performance on Claude Sonnet 5. They are the options to consider when a computer use workload is particularly cost-sensitive.

**"The suggested resolution settles the matter."** The ideal settings depend on the use case and are found by running your own tests. A team with a tight budget might, for example, run the same set of tasks at 1080p, 720p and 1366×768 and compare the results. Resolution is also not the only setting worth varying. Effort, the parameter that trades intelligence against token spend, can be tested as well, and experimenting with it can help tune the behavior of Claude Sonnet 5 in computer use.